Early thinking, such as a launch plan still taking shape, a decision with several open options, or a team retro, often comes before anyone can say what the finished product looks like. That stage is what Claude Whiteboards, a beta shared board for thinking with Claude, is useful for. A doc or deck can come afterward: once the thinking is done, tell Claude something like "Turn this board into a project plan."